**`ErrorDetails` in the Anthropic SDK for Rust 0.2.0**

`ErrorDetails` was trimmed in a breaking change in version 0.2.0 of the Anthropic SDK for Rust, released on 2026-12-16. It lost its variants for error codes that come without data, and their types, such as `AlreadyMemberErrorDetails`, were removed. For such a code, `details()` returns `ErrorDetails::Unknown`. Match on `error_code()` instead, since it still returns an `ErrorCode` variant for each one, for example `ErrorCode::AlreadyMember`.